**Returning to a session in the Claude Agent SDK**

Returning to a session, the saved conversation history of an earlier Claude Agent SDK run, gives the agent its full context from before. It still has the files it already read, the analysis it already performed, and the decisions it already made. With that context in place, you can ask a follow-up question, recover from an interruption, or branch off to try a different approach.